Switching on every promising change at once is not always possible on the Claude API. A workload that uses message threads to stop re-sending the conversation cannot also use the changes a thread excludes. When a measured latency search builds its sets of changes to run together, it keeps such conflicting changes apart, so no single set contains both. The separate sets that result are alternative combinations.